A team that wants an AI assistant to reach and manage its customer support data through natural-language requests can look to the Zoho Desk MCP Server, which is built for that purpose according to its marketplace description. The server appears on the Claude marketplace under the name Zoho Desk, at claude.com/marketplace/plugins/zohodesk, where an "Add to Claude" button is provided.